**Filter conditions for `select`, `status`, `multi_select` and related Notion properties**

The `select` and `status` properties in the Notion API are filtered with `equals`, `does_not_equal`, `is_empty` and `is_not_empty`. A second group, made up of `multi_select`, `people`, `relation`, `created_by` and `last_edited_by`, uses `contains`, `does_not_contain`, `is_empty` and `is_not_empty`. Two types have only a pair of conditions: `checkbox` supports `equals` and `does_not_equal`, and `files` supports `is_empty` and `is_not_empty`. The notion-api skill in Anthropic's claude-tag-plugins repository lists these sets.